**Q: I assumed that counting tokens with the Anthropic Python SDK meant calling `client.messages.create` with some special option. Is that how it works?**

Token counting has its own method. In the Anthropic Python SDK, you call `client.messages.count_tokens(**params)` on your client object. It sends a POST to `/v1/messages/count_tokens`, which is a different endpoint from the `/v1/messages` path that `create` uses.

```python
count = client.messages.count_tokens(**params)
# POST /v1/messages/count_tokens, returns MessageTokensCount
```

The return types also differ. `count_tokens` gives you a `MessageTokensCount`, while `client.messages.create(**params)` gives you a `Message`. Both methods belong to the Messages resource, so you reach them through `client.messages`.